`## Closed` is the heading on the `Open work: <company>` page of the Claude for Manufacturing plugin that receives paused lines once they are closed out. A line counts as closed out when it is quoted, declined or withdrawn, or when a sourcing event is decided and closed by the buyer. Each Closed line takes this form:

```
- <reference> | <state> <close date>
```

The close date is the first date after the reference. The files belonging to a closed line are dropped 90 days later.